Create Service Account Workspace Member (`POST /v1/organizations/workspaces/{workspace_id}/service_accounts`) in the Claude API also handles service accounts that are already explicit members of the workspace. In that case the account's existing `workspace_role` is replaced with the value supplied in the request. For example, this body sets the role of an existing explicit member to `workspace_developer`, whatever role it held before:

```json
{
  "service_account_id": "svac_01SDCCSbTxrXDpWc1phhtcfK",
  "workspace_role": "workspace_developer"
}
```